For its weekly reliability report, a wildfire-risk mapping startup wants separate charts for three ways the second model's run can go wrong: being throttled, finding no capacity, and taking too long.

The advisor tool already labels each case. In this Messages API beta (header `advisor-tool-2026-03-01`), an executor model consults an advisor model, and the advisor's own server-side run is called the sub-inference. When it fails, the `advisor_tool_result` block contains an `advisor_tool_result_error` with an `error_code`:

| Chart | `error_code` | What happened to the sub-inference |
| --- | --- | --- |
| Throttled | `too_many_requests` | It was rate-limited. |
| No capacity | `overloaded` | It hit capacity limits. |
| Too slow | `execution_time_exceeded` | It timed out. |

The request still succeeds in all three cases and the executor proceeds without further advice, so the counts come from response content.